`BetaSkill` names the Skill resource of the Claude Skills API in SDK releases that dropped the `skills-2025-10-02` header, including Python 1.2.0 and TypeScript 0.122.0. In earlier releases the same name belonged to the Skill reference inside a `container` in the beta Messages types. That reference type is now `BetaContainerSkill`, and it keeps the fields `type`, `skill_id`, and `version`. The two names line up with `Skill` and `ContainerSkill` in the non-beta types.